**Claude has no `EnterWorktree` or `ExitWorktree` tool**

If you ask Claude to work in a git worktree during a Claude Code session and it lacks the `EnterWorktree` or `ExitWorktree` tool, a setting may be the cause. Check whether `permissions.blockWritesOutsideWorkingDirectories` is on, because with that key enabled the two tools are taken away or calls to them are refused. For an interactive session there is a way to keep the key and still get a worktree: launch with `claude --worktree` so the session begins inside one.